**Condensing old turns while keeping recent ones**

*Long debugging sessions on Claude Fable 5.1. Plan: overwrite the oldest turns with a recap and keep the last ten verbatim. Sound?*

Not quite. Summarizing older turns in place alters the history ahead of the thinking blocks you kept, so they fail the Claude API's prefix check, and the prompt cache is invalidated from the edit onward. The better route is to let server-side compaction or context editing handle trimming. If your code must do it, one approach is to replace the entire history with a single summary message plus the new user turn, and nothing else. Since no thinking blocks carry over, none can fail, and Claude Fable 5.1 thinks afresh on the compacted conversation.